**What a feedback loop does about late signals**

The feedback loop described in Claude Academy's AI-native SDLC playbook is a check, such as tests, a build, or a screenshot, that Claude runs on its own work. It addresses the late-signal problem. Traditionally, CI reports minutes after a change, a tester days after, and production weeks after. When an agent writes the code, that delay forces a person to check all of its output, and the person becomes the bottleneck. With the loop in place, Claude iterates until the check passes, so the engineer receives work that has already passed it.